Minutes after finishing setup, an engineer at a game-localization studio requests the first sign-up link for a publisher client and gets a `404`. She compares the ID with her records twice, and it matches.

With a correct user profile ID, a `404` on creating an enrollment link for zero data retention (ZDR) on the Claude API points to two other things to check. One is whether an admin accepted the Platform Zero Data Retention terms in the Verification Portal; the Enterprise Frontier Safeguards terms don't replace them. The other is whether the organization creating the link is set to **Customer use** in the portal. If both are in order, timing may explain it, because access can take a few minutes, so she can wait and retry. An error that continues goes to the account team.